**Q: I write hooks for Claude Code. How can a hook tell whether an MCP server is one of Claude Desktop's own?**

Look at `built_in`. Claude Code 2.1.337 (December 4, 2026) added `built_in` to the MCP server details that hooks receive, and Claude Desktop sets it on its own servers. A hook that reads those details can use it to recognize a server that Claude Desktop supplies.

Be careful about what you conclude from the marker. Some of Claude Desktop's own servers run commands or control the computer, so `built_in` tells you where a server comes from and does not mean that the server is limited to harmless actions. A hook that waves through every `built_in` server would include those servers too.